Six Opus models, four Sonnet models, three Fable models and one Haiku model can have their Messages API inference geography chosen on the Claude API, Claude Platform on AWS and Claude Models on Google Cloud (Anthropic managed) alike. The Opus versions are 5.6, 5.5, 5, 4.8, 4.7 and 4.6. Sonnet covers 5.6, 5.5, 5 and 4.6, Fable covers 5.2, 5.1 and 5, and the Haiku model is Claude Haiku 5.5. These fourteen Claude models support data residency (`inference_geo`) on all three listed platforms.